A ticket at a commercial greenhouse is about to be closed as "certificate updated," but only one of the two servers behind Claude's irrigation-log tools was touched.

The servers form a Claude Enterprise MCP tunnel install on Docker Compose: a first host and one added host, which uses the first host's certificate authority (CA). The stored CA was lost, setup added a new one, and the first host now serves the new server certificate. The next action is to copy that certificate to each added host. An install with no added hosts has nothing to copy.

Running setup on the second server is the wrong shortcut, because on an added host it can add a second CA to the tunnel and replace that host's certificate. The tool call test waits until each added host has the new certificate. Research preview tunnels need release 3.0.0 or later.